**Q: I'm new to contributing to MCP. What path does an idea take through the transports group, start to finish?**

The Model Context Protocol (MCP) Transports Working Group moves work through four steps, in this order:

1. Write a core problem statement in the group's repository, `modelcontextprotocol/transports-wg`, so that the group agrees on the problem and its requirements.
2. Define a solution together with other interested participants.
3. Review the solution and iterate on it to address the group's feedback.
4. Present the solution to MCP's Core Maintainers as an SEP, meaning a proposal submitted through MCP's SEP process.

The fourth step has a precondition: the group must first reach consensus under its decision-making process. Because the problem statement leads, the workflow is called problem-first.